A team lead reviews a colleague's draft for the Anthropic SDK for TypeScript before it goes out. It bundles a large feature with an unrelated fix, and its description is one sentence long.

The `CLAUDE.md` of anthropics/anthropic-sdk-typescript asks for one logical change per PR, so the unrelated fix moves elsewhere and the large feature is split into stacked PRs. A behavior change is ported to the other SDKs with the sibling PRs linked, or the author says why it is specific to this language.

The description needs more as well. It says what was wrong, with a short before and after, what changed, and how the author knows it works. It lists every new public name, parameter, and option. It calls out behavior changes, wire-level changes, breaks in hand-written API, divergence from the other SDKs, and anything the author could not verify.